# onUserJoin Versus onUserVideoStatusChanged in the Zoom Video SDK for Windows

Two callbacks in the Zoom Video SDK for Windows hand the application a list of users, and either might look like a place to start showing remote video. The Windows video-rendering example in the Zoom plugin from Anthropic's knowledge-work-plugins repository treats only one of them as correct when using the Canvas API, which renders video directly to the application's window.

| | `onUserJoin` | `onUserVideoStatusChanged` |
|---|---|---|
| Helper argument | `IZoomVideoSDKUserHelper*` | `IZoomVideoSDKVideoHelper*` |
| User list argument | `IVideoSDKVector<IZoomVideoSDKUser*>*` | `IVideoSDKVector<IZoomVideoSDKUser*>*` |
| Label in the example | WRONG | CORRECT |
| Video state | May not be ready yet | Checked before subscribing |

The two signatures share the same list type and differ in the helper they receive. The difference that matters is timing. A user can join before their video is ready, so the Zoom plugin's critical rule is to wait for the video status change before subscribing.

Ignoring the rule produces a specific failure. According to the example, this call made inside `onUserJoin` returns Error 2 (Internal_Error) because the video is not ready:

```cpp
user->GetVideoCanvas()->subscribeWithView(hwnd, aspect, resolution);
```

Inside `onUserVideoStatusChanged`, the example first asks whether each remote user's video is actually on, and then acts in either direction:

```cpp
ZoomVideoSDKVideoStatus status = user->GetVideoPipe()->getVideoStatus();
if (status.isOn) {
    SubscribeToUser(user);
} else {
    UnsubscribeFromUser(user);
}
```

A true `status.isOn` means subscribing is safe. A false value means the video has been turned off, so the handler unsubscribes from that user.